A developer building a campus help bot wrote one Python function that vectorizes everything identically, both the stored policy articles and the questions that students type. The bot uses Voyage AI embeddings, numeric representations of text for semantic search, because Anthropic has no embedding model of its own. A reviewer asks why the two kinds of text are not told apart.

For retrieval, Voyage AI's `input_type` parameter states which role a text plays. Corpus documents are embedded with `input_type="document"`, and the search query with `input_type="query"`. Using the `voyageai` package and `voyage-4`:

```python
import voyageai

vo = voyageai.Client()

documents = ["Library books can be renewed online twice."]
query = "How do I keep a book longer?"

doc_embds = vo.embed(documents, model="voyage-4", input_type="document").embeddings
query_embd = vo.embed([query], model="voyage-4", input_type="query").embeddings[0]
```

The model stays the same in both calls, and the label changes with the text's role.